Multiplying the standard rate by 1.1 is the wrong method for pricing region-specific Claude inference on a partner-operated platform. That multiplier belongs to `inference_geo: "us"` (US-only inference, Claude 4.6 and later) on the Claude API, Claude Platform on AWS and Claude Models on Google Cloud (Anthropic managed). Two similarly named offerings fall outside it and follow their own regional pricing: Amazon Bedrock and Claude Models on Google Cloud (Google managed).